# Decision guide: the shell can't find `claude`

PATH is the list of directories that a shell searches for commands. When Claude Code seems to be missing after an install or update, these questions separate a PATH problem from its neighbors.

**1. Did the problem begin right after an update on Windows?**
If `'claude' is not recognized` or `Couldn't start C:\Users\you\.local\bin\claude.exe` appeared immediately after updating, restore `claude.exe` from its backup. A `Couldn't start` message at any other time contains its own fix, so follow that.

**2. Is Claude Code installed at all?**
On Windows you might run:

```powershell
where.exe claude
```

The reply `INFO: Could not find files for the given pattern(s).` is the cue to check whether Claude Code is installed.

**3. Is it installed but unreachable?**
`command not found: claude` and `'claude' is not recognized` are PATH errors. `Native installation exists but ... is not in your PATH` is solved by adding the install directory to PATH. The same step applies when the PowerShell installer completes but `claude` is not found or an old version answers; open a new terminal after the change.

**4. Was a write refused?**
`zsh: permission denied: /Users/you/.zshrc` and `bash: /home/you/.bashrc: Permission denied` mean that the shell config file has to be made writable. `EACCES: permission denied` during install concerns a different location, and the permissions to fix are those of the install directory.

**5. Does the command run but hang?**
Shell config paths matter here too. When `claude doctor` prints nothing and never returns, or `claude update` stalls after `Checking for updates`, move the directory that sits at a shell config path.